**Moving from the admin console to standard Claude Desktop**

*We're leaving the Enterprise Admin Console, but not for our old MDM or bootstrap setup. Users are going to standard Claude Desktop in another organization. Which profile do I push?*

Deploy a managed profile made of standard Claude Desktop keys, and set `forceLoginOrgUUID` in it to the ID of the organization that your users move to. The combination of `deploymentMode` set to `3p` and `disableDeploymentModeChooser` set to `true` is for the other route, returning to MDM or bootstrap delivery. Keep `forceLoginOrgUUID` in the profile after the move. On Claude Desktop 2.37337.0 or later, a device without it goes back to the admin console's configuration at its next launch, and the user isn't asked.